Logging in again to an existing `ant` CLI profile does not replace its base URL, since the address from the first login stays. An `admin` profile created earlier can therefore still point elsewhere after an `org:admin` login made for managing Claude API organization resources with the beta `anthropics/anthropic` Terraform provider. Follow the login with a second command, `ant profile set base_url`:

```bash
ant auth login --profile admin --scope org:admin --base-url https://api.anthropic.com
ant profile set base_url https://api.anthropic.com --profile admin
```